`ReviewExpiryDays` is the one thing that you can set after creating the bucket and IAM roles for Enterprise Frontier Safeguards (beta) customer-owned storage on Amazon S3. The bucket, its bucket policy, the policy on its KMS key, and the roles must all stay as they were created. Anthropic's checks fail if they find a change other than that setting.